A triage run on Claude Sonnet 5 went from $0.55 to $1.02, close to twice the cost, while the job stayed the same 20 issues. Prompt caching was enabled throughout Anthropic's measurement and did not absorb the increase. What changed was the tool count, which grew from 7 to 502 with all of them loaded. No run called any of the added tools, so the extra spend was the price of carrying unused tool definitions.